Default effort on the Claude Messages API is set per model. Claude Opus 5 defaults to `high`, while Claude Opus 5.5 defaults to `medium`. Claude Sonnet 5.5 and Claude Fable 5.2 both default to `high`. Effort governs thinking, tool calling and self-verification, and the amount a model thinks at a given level can also differ from one model to another. When upgrading to a newer Claude model, sweep the effort levels again on it before switching.